OnePay's integration for Claude supports looking at both spending and holdings. On the spending side, its Claude marketplace listing says users can drill into transactions by date, merchant, or category to understand where their money goes. On the holdings side, the listing says users can monitor their investment portfolio and crypto holdings alongside their cash.